Replay Theater is a Claude Code mod, a plugin with hooks and its own UI, that demonstrates how to add a slash command and an interactive pane. Its command is registered from `session.start` and handled in `command.run`:

```text
/replay
```

The interface is a `Pane` holding `Button` elements with hotkeys. If the terminal can't place a pane, the mod falls back to `AbovePrompt`, the band above the prompt. Its README calls that fallback untested, since both widths tried (80 and 120 columns) placed the pane.